Suppose a team's Git server listens on port 8443 at `git.example.com`, and sessions on a self-hosted Claude Managed Agents server need its repositories. An entry of `example.com` wouldn't work, since entries don't cover subdomains and wildcards aren't supported. A plain `git.example.com` would allow only port 443. The entry that fits is `git.example.com:8443`, placed in `git.allowed_hostnames` (`CMA_GIT__ALLOWED_HOSTNAMES`), the exact-match list of permitted Git hosts. Until that list is set, the server refuses every repository.